# Briefing for a product manager: who does what in a browser agent

You asked for a plain account of responsibilities in our planned agent, which fills in supplier web forms using Claude's browser use tool (`browser_toolset_20260801`).

**We run the browser.** Claude asks for actions, and our application carries them out. We plan to use the browser toolset class in the TypeScript SDK, which is in beta; the Python SDK has one too. Under that arrangement the SDK runs the loop and whichever checks we configure, and we supply the driver that operates the browser. We can adopt a partner's driver or write one in Python or TypeScript.

**Some data stays and some is sent.** The browser session remains in our environment, along with files that are downloaded or uploaded. Screenshots, page text and tab state that we return to Claude become part of the API request. The standard retention policy covers that content, or a zero data retention (ZDR) arrangement where one exists. The tool is eligible for ZDR, with restrictions on Covered Models.

**What we send is also what we pay for.** Billing follows standard tool use pricing. Every request carries an overhead for declaring the toolset. On top of that, screenshot and zoom images are billed as image input, and text results (accessibility trees, page text, console or network entries) add tokens.

**Three risks come with the category.** Browser use inherits the general agent limitations of the computer use tool, Claude's tool for controlling a desktop. They are latency, limits on vision accuracy, and prompt injection. Supplier pages count as untrusted input, and a submitted form has real effects, so the schedule needs time for choosing and testing our checks.